`interactive_message_actions` is the Zoom Team Chat webhook event that fires when a user clicks a button in a chatbot message. The Team Chat webhook guide of the partner-built Zoom plugin, in Anthropic's knowledge-work-plugins repository, shows a payload with `accountId`, `toJid`, `messageId`, `userName` and an `actionItem` object, which describes the clicked button through its `text` and its `value`:

```javascript
{
  "event": "interactive_message_actions",
  "payload": {
    "accountId": "...",
    "toJid": "...",
    "actionItem": {
      "text": "Approve",
      "value": "approve"  // This is what you check
    },
    "messageId": "...",
    "userName": "John Doe"
  }
}
```